**Question:** Python MCP client: how do I get the server's tools?

**Answer:** With the Model Context Protocol (MCP) Python SDK, call the built-in `list_tools` function on the client session, which is the connection to the MCP server, and return the `tools` field of the result. In the custom client class from the Claude Academy course on Claude with Google Cloud's Vertex AI, `self.session()` gives access to that session, and the method looks like this:

```python
async def list_tools(self) -> list[types.Tool]:
    result = await self.session().list_tools()
    return result.tools
```

The call is asynchronous, so it needs `await`. The session hands back a result object, and the method returns `result.tools` so that callers receive a list of `types.Tool` items.